**Limit** and **Sort order** are seat tier values in Claude for Government. **Limit** is the number of seats allocated for a tier, and **Sort order** helps decide which tier a joining user gets when no group-mapped or marked tier applies. A change to either value leaves people who already hold a seat on their current tier. Mapping directory groups to tiers is different, because it can move some existing seat holders.